The Compliance API Activity Feed, which logs Claude Files API uploads, content downloads, and deletions, has two gaps. It does not record listing files or retrieving file metadata. It also does not record operations that occur while the Compliance API is off, and you cannot recover those records later. Turn the Compliance API on before you rely on this audit trail.